**Levels of Repair in Agent Battle, from Restart to Fresh Clone**

The `/cwc-fix` command in Agent Battle (anthropics/cwc-workshops), a workshop in which a cloud agent drives a local Minecraft bot, offers remedies of increasing scope.

**A plain restart.** `./setup.sh --restart` covers three failures: a dead server (no `java` process), a dead bot (no `node bot.js` process, often after a heap out-of-memory error on a long run or a kick by the server), and a hung bot (the process is alive but its state is unreachable).

**A patch with a restart.** When the viewer at `:8088/view` is blank blue, the cause is a prismarine-viewer y<0 bug. The remedy below is followed by a hard refresh of the browser with Cmd-Shift-R or Ctrl-Shift-R.

```bash
(cd bot && node patch-viewer.cjs) && ./setup.sh --restart
```

**The universal fix.** For situations of doubt, one line yields a fresh world, bot, relay registration and agent in roughly 30 seconds. The participant then re-runs `python3 my_agent.py`.

```bash
./setup.sh --restart && rm -f .agent_cache.json
```

**The nuclear option.** If even `--restart` does not help, the old stack is stopped first and the repository is cloned into a new directory.

```bash
./setup.sh --stop
cd ~ && git clone https://github.com/anthropics/cwc-workshops cwc-fresh
cd cwc-fresh/agent-battle
```

The participant's three environment variables are re-exported there, and `./setup.sh` is run. According to the command, a fresh clone has resolved at least one relay-registration failure that could not otherwise be diagnosed: "clean socket open, instant 1006, server never sees the message".